`error.details.error_code` can be found in the text of the error that an Anthropic SDK call fails with when the Admin API refuses a customer-owned storage request for Google Cloud Storage, under the Enterprise Frontier Safeguards (EFS) beta. In the Python, TypeScript, C#, Go, Java, PHP and Ruby SDKs, that text holds the whole response body. Rust differs: its error text lacks the body, so call `error_code()` on the API error.